A systems administrator needs to know which piece of a court-monitoring setup creates files and where those files land, so that she can collect them after each run. In the `docket-watcher` managed-agent template from Anthropic's anthropics/claude-for-legal repository, that piece is `tracker-writer`, the Write-holder among the three isolation tiers. It has the `Read`, `Write` and `Edit` tools and no connectors. It produces two files:

```
./out/docket-report-<date>.md
./out/deadlines.yaml
```

The first is the narrative docket report, and the second is the structured deadline feed. `tracker-writer` never sees raw filings. The template separates things this way because court filings are untrusted input in which a filer can embed prompts, URLs and instructions. The tier that can write files is therefore kept away from the filer's text, and the administrator finds its output in `./out/`.